**I'm trying to get my own colleagues interested in AI. How did adoption spread inside Charm Industrial, and did it change anything for the scientists?**

It was driven from the top. Six months before Anthropic's case study on Charm Industrial's use of Claude, the carbon removal company's leadership launched a company-wide AI initiative, which the case study says transformed its culture. As the case study describes it, employees actively share AI discoveries in dedicated Slack channels, and teams across the organization experiment with new use cases and learn from each other's successes. On the scientists, Head of Product Kevin Niparko said: "We've eliminated much of the routine work that consumed our scientists' time, allowing them to focus on advancing our carbon removal technology."